A newsroom runs a fact-gathering agent whose tool settings were written months ago. Each entry names a tool, switches it on or off, and sets a permission rule. After hearing that these entries gained new fields, the developer wonders whether the old requests need rewriting before the next deploy.

In Claude Managed Agents, those settings sit in the `configs` array of `agent_toolset_20260401`. As of August 19, 2026, each entry is identified by its `name` and typed by a `type` field, which is optional. Requests that pass only `name`, `enabled`, and `permission_policy` continue to work, so the newsroom's existing requests are still valid.

The difference shows up in code written against the typed SDKs, where `configs` entries become per-tool types. The tools now accept different fields: `web_fetch` takes `max_content_tokens`, and `web_search` takes `user_location`. Code that builds entries in a typed SDK should use the type for each tool.